An embedded engineer has run the Claude desk pet for a while and now has a different device in mind, with its own look and behavior. He is unsure whether to send a series of pull requests that reshape the original or to start from his own copy.

Anthropic's repository anthropics/claude-desktop-buddy states its preference in the first line of its CONTRIBUTING.md: "The best contribution is a fork." A fork is a separate copy of the repository that he controls and can change freely.

The maintainers explain that the repository is a reference implementation, one worked example of a device speaking the BLE protocol in `REFERENCE.md`, and that it isn't actively maintained. They would rather a developer build the device he wants than bend this one into it. Their instruction is "Fork it and make it yours," so the engineer should make his changes in his own fork.